**How to set up Verity by Codacy in a project**

Verity by Codacy is a plugin from the Claude marketplace. It includes six components: analyze, feedback, init, insights, learn and memory. The one that handles setup is init.

1. Run init in the project. It asks its setup questions inside the session.
2. Answer the question about signing in.
3. Answer the question about the Standard, which concerns the rules Verity uses for the project. There are two options: use the team's Standard, or write project rules from a repo profile.
4. Let init finish. It signs in and runs the install.

The plugin also includes six hooks, each of which runs at a set point in the work. SessionStart runs when a session starts, and SessionEnd runs when a session ends. UserPromptSubmit runs when a prompt is submitted, and PreToolUse runs before a tool call. Stop runs when Claude finishes responding. PostCompact runs after a conversation is compacted.

The Standard can be revisited later through the insights component, which manages the Standard's evolution suggestions. Insights also reports project quality metrics drawn from accumulated run data. It is meant for the moments when a user asks for quality trends or metrics, or asks whether the Standard should change.